**Is there a special endpoint for querying uploaded files?**

*Experienced with the Messages API, first time with files. In Rust, once a message references an uploaded file, do I send it through something on `client.files()`?*

No, it goes through the ordinary Messages API. In the Anthropic Rust SDK, `client.files()` manages the files themselves, while the request that asks Claude about one uses `client.messages().create`:

```rust
use anthropic::types::messages::{ContentBlockParam, DocumentBlockParam};

let question = MessageParam::user([
    DocumentBlockParam::from_file_id(&file.id).into(),
    ContentBlockParam::text("Summarize this report."),
]);
let params = MessageCreateParams::new("claude-opus-5-6", [question], 16000);
println!("{}", client.messages().create(params).await?.text());
```

`file` is the object returned by the Files API upload. `MessageCreateParams::new` builds the request, here for the model `claude-opus-5-6`, and calling `.text()` on the response gives you the reply text.